Before provisioning code tries to cap a Claude workspace's fast mode throughput, it should check what the Rate Limits API's list endpoints return for the organization. Where fast mode limits appear in those listings, a model group (an entry with `group.type` of `model_group`) accepts workspace overrides for them through Set Workspace Rate Limits. Output tokens per minute in fast mode go by the limiter type `fast_otpm`. Cache-aware input tokens per minute in fast mode go by `fast_itpmca`. Neither type is settable on a `batch` or `web_search` group, and Claude Platform on AWS has no support for setting workspace rate limits.